A design agency tests its Claude Enterprise MCP tunnel on Docker Compose and runs production with Helm. A developer adding a documentation MCP server wants to know which files to edit in each.

The route, a line mapping a name to the server's internal URL, goes in a different place per deployment. For Helm, Argo CD, or `kubectl apply`, it goes in the chart values:

```yaml
gateway:
  config:
    routes:
      docs: http://docs-mcp.example.corp:8080
```

Docker Compose takes two edits. The route goes under `routes` in `config/mcp-proxy.yaml`:

```yaml
routes:
  docs: http://docs-mcp.example.corp:8080
```

Its name also goes under `servers` in `config/tunnel-client.yaml`:

```yaml
servers:
  - name: docs
```

The developer makes one edit for production and two for the test host, keeps the existing entries, and then applies the change to each running tunnel stack.